Four months separate two pairs of Claude models in how far their most dependable knowledge extends. It reaches June 2026 on Claude Haiku 5.5 and Claude Fable 5.2, and October 2026 on Claude Sonnet 5.6 and Claude Opus 5.6. Each date is the model's reliable knowledge cutoff, the point through which its knowledge is most extensive and reliable. Claude Fable 5.2's training data also ends in June 2026.